**Decision guide: two ways to ask Claude for progress updates**

Progress updates are short notes that Claude writes between tool calls, available in beta on Claude Platform for models including Claude Opus 5.5, Claude Sonnet 5.5 and Claude Fable 5.2. On these models the notes get sparser under two conditions: when the effort setting is raised, and when a chain of tool calls grows long. A developer who needs more of them can pick between two approaches.

**Ask in the system prompt.** You add an instruction telling Claude to write progress updates as it works. The change is to prompt text, and your agent loop needs no counting logic. Consider it when you know ahead of time that users will watch the agent and want notes, for example when the agent is configured with high effort.

**Remind a quiet agent.** This pattern goes by the name "Reminding a quiet agent to send progress updates." The application keeps a tally of silent tool-calling steps, then sends Claude a turn-scoped system message that requests an update. Because it depends on a count, it responds to silence that you have observed. Consider it for an agent that makes many tool calls in a row and may stop reporting partway through.

Whichever you choose, the text still has to be returned to you. The default `display` value on these models is `"omitted"`, which leaves update blocks empty. Use `display: "updates"` with the `thinking-display-updates-2026-08-18` beta. On Claude Sonnet 5.5, `type: "between_tools"` also returns the update text, needs no beta, and produces no reasoning blocks.